Kofi is a payments analyst at an electronics retailer. A colleague mentioned that an AI agent can now look into the company's Checkout.com account, and Kofi cares only about that side of it. He wants the exact names of the tools concerned with payments rather than with documentation.

In the Claude marketplace, the Checkout.com plugin, which its listing calls the Checkout.com MCP, has four payment tools, each with the prefix `payment-actions___`:

```
payment-actions___get_payment_actions
payment-actions___get_payment_details
payment-actions___list_entities
payment-actions___list_processing_channels
```

Two names start with `get_` after the prefix and two start with `list_`. The listing says that users can look up payment details, payment history, entities and processing channels in their Production account, and that this access is read-only. The plugin's remaining eight tools are developer documentation tools.